**I already export DO_NOT_TRACK=1 for my other command-line tools. Do I need a separate Claude Code setting as well?**

Your existing export is enough. Claude Code honors `DO_NOT_TRACK` as the cross-tool convention that many developer CLIs recognize, and a value of `1` opts you out of telemetry with the same effect as Claude Code's own `DISABLE_TELEMETRY` variable. That includes the side effect: feature-flag fetching is disabled too.

The two variables differ in how their values are read. `DO_NOT_TRACK` is a standard boolean, so `DO_NOT_TRACK=0` leaves telemetry on. `DISABLE_TELEMETRY` opts out on any non-empty value, even `0` or `false`, and has to be unset before telemetry comes back.